From 7% to zero: that was the change in one small team's fuel tax filing error rate after it rebuilt its core system with Claude, according to Anthropic's Lina Ochman. The rebuild followed a downturn that cost the firm 60% of its clients and a 30-day notice from its core software vendor. Afterward the same five people could handle double their former peak volume. Ochman's Claude SMB Tour article of September 10, 2026 describes the firm as a trucking compliance shop in Tennessee.